Three internal services sat behind the breached link at a crop-planning startup: a soil-data server, a forecast server, and the server that handles sign-in for both. The engineer's cleanup list covers only the link itself, which leaves a gap.

When an MCP tunnel in Claude Enterprise is compromised, the servers behind it are affected too, since an intruder who runs a trusted proxy can read your requests. For every server that the tunnel routes to, rotate the OAuth tokens and secrets that the server issued. An authorization server that the tunnel routes to counts as one of them, so all three services belong on the list here.

Then review two sets of logs for activity that you don't recognize: the tunnel stack logs saved earlier in the response, such as `~/tunnel-logs.txt`, and the logs of the MCP servers themselves.